**My `setup` service has `init` arguments baked into its compose `command`. If I tack `renew-cert` on at the CLI, do both end up running?**

Only `renew-cert` runs. For MCP tunnels on Claude Platform (research preview) deployed through Docker Compose with programmatic access, you renew the server certificate from `mcp-tunnel/` like this:

```bash
docker compose run --rm setup renew-cert --output=dir:/data
```

The arguments typed after the service name take the place of the `setup` service's `command`, which is where the `init` arguments live. The service's `entrypoint` stays as it is. What the container executes is therefore `/setup renew-cert --output=dir:/data`. The proxy picks up the renewed certificate automatically, without a restart.